Claude Opus 4.8 and Claude Opus 4.7 share the same thinking rules in the Messages API. Thinking is opt-in: the models don't think until the request's `thinking` field selects adaptive mode, which lets Claude determine whether and how much to think.

```json
{"type": "adaptive"}
```

An explicit `"disabled"` is accepted and leaves thinking off, the same outcome as sending no field. Extended thinking, the deprecated `"enabled"` type that runs against a token budget, returns a 400 error on both versions.